The first draft of a login callback for a climbing gym's booking app grabs the code from the URL and carries on. On any failure it renders a message on the same page, with the code still showing in the address bar.

Sign in with Claude (in beta) expects the back end to confirm that every callback answers its own request before doing anything else. There are three checks, in a fixed order:

1. `state`, the random value the back end stored when the sign-in began, must match.
2. `iss`, the issuer of the sign-in, must be `https://identity.anthropic.com/users`.
3. `error` must be absent.

When `state` or `iss` is missing or wrong, the gym's back end stops and redirects the browser to an error page. The redirect matters because it takes the code out of the address bar.